Two teammates use Claude Code with their Claude Console accounts. For one, Claude Code created an API key during sign-in and placed it in the Claude Code workspace; the other signed in without a key. The beta Usage and Cost Analytics API attributes each person's requests to that person regardless of the method, through `actor`. Their rows differ in `api_key_id`, which contains the created key's ID for the first teammate and `null` for the second.